**Side-channel metrics in an eval**

Side-channel metrics are measurements taken alongside quality, such as latency, cost and output tokens. An eval of a Claude-powered app records the ones its owner picked on every case, whichever method grades quality: programmatic check, pairwise comparison, pointwise rubric or human spot-check. They are kept as separate columns next to the quality score and are not folded into it.